Priya is estimating the work for an admin console that controls where employees of a university may place calls. Before she sizes the project, she wants to count the operations involved and learn whether they differ between the whole account and a single person.

The Zoom plugin's granular OAuth scopes reference, in anthropics/knowledge-work-plugins, lists the same six Zoom Phone Outbound Calling endpoints at each of four levels: account, site, user and common area. The six are:

1. Get outbound calling countries and regions
2. Update outbound calling countries or regions
3. List outbound calling exception rules
4. Add an exception rule
5. Update an exception rule
6. Delete an exception rule

The endpoint names carry the level, as in "Get site level outbound calling countries and regions" or "Delete user level outbound calling exception rule". Priya can plan one screen layout with these six actions and repeat it for the four levels.